Oleg maintains an internal gateway and wonders why the Model Context Protocol (MCP) didn't define a special number of its own for missing resources. He has been sketching one for his company's servers.

MCP proposal SEP-2164, created on 2026-01-28, considered a protocol-defined custom error code and argued against it. A code that only the protocol defines means nothing until every client has been updated to recognize it. JSON-RPC's `-32602` (Invalid Params) has no such cost: its meaning already fits a URI that points to no resource, and JSON-RPC libraries universally understand it.

Oleg can drop his sketch. Under the proposal, his servers MUST return `-32602` when the requested resource does not exist, and SHOULD put the failing `uri` in the error's `data` field. As a Final SEP is a historical record, he checks the current MCP specification too.